Helena manages tour logistics for a five-piece folk band. The drummer insists on a familiar chain wherever possible, while the singer prefers small, one-of-a-kind places. Helena would like a single tool in Claude that can price both kinds of stay.

DirectBooker, a hotel plugin in the Claude marketplace, says it covers both. By its own description, it helps find rates for independent and boutique hotels, and also for hotels from all major hotel brands worldwide. The brands it names are Best Western, Choice, Hilton, Hyatt, Marriott and Radisson, followed by "and more," so the six are examples and the list is open-ended. On that claim, Helena could look for a Hilton or Marriott room for the drummer and a boutique property for the singer with the same plugin. In either case, the reservation is completed directly with the hotel on its official website.